**Resending the original `tools` array**

The `tools` array on a programmatic tool calling continuation should match the one from the original Claude API request. A continuation is the request that delivers a tool result to code Claude has paused. The code execution entry (version `code_execution_20260120` or later) has to remain, because the paused code cannot resume without it. Custom tools come back too, along with their `allowed_callers`, the field that says where a tool may be called from.

```python
# Python SDK
tools = [
    {"type": "code_execution_20260120", "name": "code_execution"},
    {
        "name": "query_database",
        "description": "Execute a SQL query against the sales database. Returns a list of rows as JSON objects.",
        "input_schema": {
            "type": "object",
            "properties": {"sql": {"type": "string", "description": "SQL query to execute"}},
            "required": ["sql"],
        },
        "allowed_callers": ["code_execution_20260120"],
    },
]
```